A contractor setting up Zoom Phone across a hotel's shared spaces has written two calls, one to create setup codes and one to read them back. He used the same path for both and wonders whether that is right. It is not. In the Zoom Phone API, activation codes for common areas use two paths that differ by one letter.

```
POST /phone/common_areas/activation_code    Generateactivationcodesforcommonareas
GET  /phone/common_areas/activation_codes   listActivationCodes
```

Generating codes is a POST to the singular `activation_code`, and listing them is a GET on the plural `activation_codes`. The names on the right are the operation IDs, and the first is written as one long word with only its initial capital. Both entries appear in the Phone reference (`skills/rest-api/references/phone.md`) of the partner-built Zoom plugin in Anthropic's knowledge-work-plugins repository, which mirrors the official Zoom API Hub OpenAPI document.